Two otherwise identical Claude API requests, neither specifying an effort level, can run at different levels. The one sent to Claude Fable 5.1 or Claude Fable 5.2 runs at `high`; the one sent to Claude Haiku 5.5, Claude Sonnet 5.6 or Claude Opus 5.6 runs at `medium`. The cause is each model's default for the `effort` parameter, which steers adaptive thinking. A Claude model whose specifications show no default effort lacks support for the parameter altogether.